A consultant who advises clients in regulated industries is preparing a briefing on AI agent security. One client has asked whether adopting stricter agent controls is a separate project from the rules it already follows, and whether the topic can wait.

Anthropic's guide "Zero Trust for AI Agents" speaks to both points. It states that for regulated industries, HIPAA, FINRA, GDPR, FedRAMP, and the EU AI Act already impose requirements that align with Zero Trust, the approach of verifying every agent action, granting minimum necessary permissions, and containing damage when compromise occurs. On timing, the guide says that adoption deadlines are approaching, and that competitive pressure means agent deployments aren't slowing down. The consultant can report, as Anthropic's claim, that the five named regimes already point in the same direction as Zero Trust, and that deadlines are nearing while deployments continue.